# Threat Model: Who Can Read a File Stored with the Claude Files API

**Asset.** Content uploaded through the Files API and identified by a `file_id`.

**Trust boundary.** The workspace. The platform draws no line around an end user, a conversation or a session, and any API key with access to a workspace can access all of its files.

| Actor | Path to the file | Control |
| --- | --- | --- |
| End user of your application | Submits a `file_id` that belongs to someone else's upload, and your server forwards it to Claude | Reject file IDs from end users and other untrusted sources. Resolve them on the server from your own user-to-file mapping. |
| Service account or colleague in your organization | Uses the Default Workspace, which is open to every service account and every user whose organization role allows API access, on top of the workspaces they were added to | Put files that must stay separate in their own workspace and use only keys scoped to it. |
| IAM principal on Claude Platform on AWS | Holds a policy that grants access to the workspace | Name the workspace in an IAM policy to grant or deny access. |
| IAM principal on Claude Models on Google Cloud (Anthropic managed) | Holds a role in the Google Cloud project | Account for the role's reach: it applies to every workspace in that project. |

**Residual risk.** The last row has no workspace-level fix. On Claude Models on Google Cloud (Anthropic managed), adding workspaces inside one project does not limit who can read, use or manage their resources.

**Application duty.** The first row is closed only by your code, which must treat each file ID as a server-side reference and record which user owns it.